**Q: What are these `memver_...` IDs I keep running into, and what would I use them for?**

Each one identifies a memory version. In Claude Managed Agents memory stores (beta), every mutation to a memory produces an immutable version with an ID of the form `memver_...`. The version endpoints serve three purposes: auditing who changed what and when, inspecting or restoring an earlier snapshot, and scrubbing sensitive content out of history with redact. Redact can't be applied to the version that is the current head of a live memory.

This Python snippet prints the history of the memory `mem` in the store `store`, newest first:

```python
versions = client.beta.memory_stores.memory_versions.list(
    store.id,
    memory_id=mem.id,
)
for version in versions:
    print(f"{version.id}: {version.operation}")
```